A security engineer named Rafael is asked to issue a credential for a nightly script. The script does one thing: it reads which team groups in the company's Claude Enterprise organization have their own Claude Code configuration. Rafael has to know what kind of key to hand over.

The script calls `GET /v1/organizations/claude_code/managed_settings/rbac_groups`, which lists the RBAC (role-based access control) Groups that have Claude Code managed settings. The credential this endpoint accepts is an organization-level Admin API key that holds the `read:claude_code_managed_settings` scope. The script sends it as a bearer token:

```bash
-H "Authorization: Bearer $ANTHROPIC_API_KEY"
```

The key alone is not enough. The Claude Code Managed Settings API is in beta for Claude Enterprise organizations only, so the script must also send `anthropic-beta: ce-claude-code-managed-settings-2026-10-06`, or the request returns `404`.